Every Monday, a plant geneticist retypes a paragraph about her project into a fresh AI chat, then spends an hour scanning journals for new papers. When a new model is announced, she has no way to tell whether switching is worthwhile.

AI Fluency for Scientists, a Claude Academy course in beta, has learners build three things that answer these three chores. The first is a workspace where Claude already knows her research, so she stops explaining it. The second is an agent that finds the new papers in her field and reports to her every week. The third is a benchmark of five tasks that shows whether a new model is better at her work. She builds each one during the course.